Handling timeouts from Claude's code execution tool means looking in two places. If a whole tool call outlasts the maximum execution time, the Claude API answers with an error code, `execution_time_exceeded`. If just one Python cell exceeds its 90-second limit during programmatic tool calling (sandboxed code calling the request's other tools), the result is an ordinary code execution result. Its `return_code` is non-zero and its output carries the status message `detection_timeout`.